Jetpost's workspaces and permissions feature covers three things, according to the plugin's listing in the Claude marketplace. Users can organize notes by team. They can control who is allowed to view, comment or edit. They can also see who wrote what, with authorship attributed to the user, a teammate or an agent. Jetpost is described as an inbox shared by a user, their team and their AI.